Lena maintains scientific Python packages and has always written their help text in reStructuredText. Starting on a contribution to the Anthropic SDK for Python, she sees that the existing help text looks different and wants to know which markup to use.

According to the CLAUDE.md guide of the anthropic-sdk-python repository, docstrings and comments are Markdown, not reStructuredText. The reason is consistency. Most of the SDK is generated from the OpenAPI spec, and the generated docstrings come from the Markdown descriptions in that spec, so hand-written ones are made to match.

The guide lists four conventions:

- Identifiers and literals go in single backticks.
- Examples go in fenced code blocks.
- Links are written as `[text](url)`.
- Arguments go under an `Args:` heading.

Lena writes her new docstrings this way from the start.